**Where `userPluginMarketplacesEnabled` doesn't reach**

`userPluginMarketplacesEnabled` is a key for Claude Desktop on third-party (3P), and it doesn't apply to Claude Code in a terminal. Marketplace restrictions for the terminal belong in Claude Code's managed settings. An organization that deploys Claude Code managed settings to a device should restrict marketplaces in them too, because in the app's Code sessions those settings can take precedence over the restrictions that Claude Desktop applies.